**Q: My weekly Claude report finished but skipped one of my connected apps, and another time it just sat there. What's going on?**

Look at the approval settings of the connector tools involved. When a scheduled task uses a connector tool that you've set to **Always ask**, or one that your organization requires approval for, the run may wait for your answer or finish without that tool. Both symptoms you describe fit that behavior.

Check which connector tools a task needs before you schedule it. One limit can't be changed from your side: if your organization requires approval for a tool, you can't allow that tool for all scheduled runs.